# Troubleshooting: prompt cache reads stay at zero on the Claude API

**Symptom.** Prompt caching is switched on, which should let Claude reuse an already-processed prompt prefix across calls, yet each response reports a large `usage.cache_creation_input_tokens` and a `usage.cache_read_input_tokens` of zero. The Claude Console, which shows the split between cache read and cache write tokens, tells the same story.

**Likely cause.** Something inside the cached block differs on every call. A timestamp at the top of the system prompt is the classic case, shown here with Anthropic's Python SDK:

```python
stamped = f"Current adjuster session started: {datetime.now().isoformat()}\n\n" + STABLE_PREFIX
system = [{"type": "text", "text": stamped, "cache_control": {"type": "ephemeral"}}]
```

Because `datetime.now().isoformat()` never repeats, each request pays for a fresh cache write and none gets a read.

**Fix.** Freeze the system prompt so that its bytes are identical from call to call. Pass `system` as a list of text blocks, put the `cache_control` marker (the explicit breakpoint that ends the cached prefix) on the frozen block, and send the time in the user turn:

```python
client.messages.create(
    model=MODEL,
    max_tokens=512,
    tools=TOOLS,
    system=[{"type": "text", "text": STABLE_PREFIX, "cache_control": {"type": "ephemeral"}}],
    messages=[{
        "role": "user",
        "content": f"[session_started={datetime.now().isoformat()}]\n{question}",
    }],
)
```

**What it was worth.** The Claude Cookbook's cost optimization guide, published August 9, 2026, recorded both versions over two calls with a prefix of about 13K tokens. The stamped version cost $0.1712 and the frozen one $0.0966, a 44% saving, because the second call read 12,969 tokens from cache and wrote none. Outputs are nondeterministic, so another run can land on different figures.

**Confirming the repair.** Log both usage fields from each response and watch their ratio, during the optimization work and after it, so that a later edit that breaks the cache gets noticed.